Claude Enterprise project tags (beta) meet two common reporting needs. The first is chargeback: a label on a claude.ai project ties that project's Claude spend to a cost center, a client-matter number, or another code. The second is aggregation: when several projects carry the same value for a tag key (the category being reported on), a report grouped by that key gives one total for all of them.